**Textbook passage: metadata first, instructions later**

Repeated work tends to come with rules. An organization wants documents in its brand formatting, notes and reports shaped by its templates, and analyses that follow its own procedures. An individual wants custom document templates, a specialized data pipeline, or consistent conventions for generating and deploying code. Agent Skills on the Claude API package such rules as folders of instructions, scripts and resources, which a Messages API request lists in its `container` parameter alongside the code execution tool.

Loading proceeds in four stages. In *metadata discovery*, the name and description of every listed Skill enter the system prompt. In *file loading*, the Skill's files are copied into the code execution container. In *automatic use*, the model, for example `claude-opus-5-6`, loads and applies a Skill once it is relevant to the request. In *composition*, several Skills combine to carry out a complex workflow.

Copying files into the container is a different event from reading them. `claude-opus-5-6` begins with the short metadata alone and pulls in a Skill's complete instructions only at the point where they are needed. A request that lists a brand-formatting Skill and a report-template Skill therefore opens with two names and two descriptions in the prompt, while both full instruction sets wait in the container.

For a custom Skill, that metadata comes from the YAML frontmatter of `SKILL.md`. The `description` field has three constraints: it must contain text, it may run to 1,024 characters and no further, and it may not include XML tags.